Over-verification is the risk that a self-check instruction carries on Claude Opus 5. That model verifies its work well without prompting, so a line telling it to check again can add tokens and latency, and the line should be removed. On other current Claude models, including Claude Haiku 4.5 and the Claude 4.6 models, the same closing line catches errors reliably, especially in coding and math. Fill the bracket with your own criteria:

```text
Before you finish, verify your answer against [test criteria].
```